`403` is the permission error of Claude API organization webhooks, a beta feature managed under `/v1/organizations/webhooks`. The API returns it when the role of your account doesn't include the permission that the request needs, and the error names that permission. For credentials governed by an organization role, such as personal and service account keys, listing or getting endpoints takes `developer` or `admin`. Creating, updating, or deleting an endpoint takes `admin`, and so does replacing its signing secret.